Every step that follows initialization in the clinical-trial-protocol skill needs the same details about the device or drug being studied, so the skill saves them once in a small file. That file is roughly 1KB of JSON, written when a new protocol is initialized and then used by all later steps. In this skill from Anthropic's anthropics/healthcare repository on GitHub, its path is `waypoints/intervention_metadata.json`.